**Is Accenture listed as a Global Premier partner for Claude?**

It is. Accenture carries the Global Premier label on the Claude Marketplace service partners page, the claude.com directory of firms that help organizations roll out Claude. In its listing, Accenture calls itself a global professional services leader with 779,000 people and deep industry expertise. It says it helps enterprises reinvent with AI, cloud and digital technologies, and that it creates measurable value worldwide through strategy, consulting, technology and operations.